**Reacting when a generated file changes mid-session**

On Amara's game project, a separate tool rewrites a level-configuration file several times a day. She wants her Claude Code automation to respond to those rewrites during a session, and her startup script is what knows where the file lives on each machine.

Claude Code has a hook event named FileChanged, and a SessionStart hook can tell it which paths to watch. SessionStart runs when a session starts or resumes. It returns `watchPaths`, an array of paths to watch for FileChanged events during that session:

```json
{
  "hookSpecificOutput": {
    "hookEventName": "SessionStart",
    "watchPaths": ["/Users/amara/game/config/levels.json"]
  }
}
```

The entries are absolute paths, so Amara's script writes out the full location instead of `config/levels.json`. The value is an array even when she watches a single file, and she can list more paths in it as the project grows.